Sessions in Claude Managed Agents are stateful resources, and each session's transcript remains stored until the developer deletes it. A session is a long-running interaction, and its major state changes can be reported through webhooks. This persistence accompanies the beta product's data-handling status: Managed Agents is not eligible for zero data retention (ZDR), except for self-hosted Managed Agents under Legacy ZDR.